Does the token for a mounted repository go in a vault? In a Claude Managed Agents session built with the Go SDK, the vault's job is to hold the GitHub MCP credential, and the session picks it up with `VaultIDs: []string{vault.ID}`. The repository is a separate session resource with its own token, written next to its URL and mount path:

```go
repo := &anthropic.BetaManagedAgentsGitHubRepositoryResourceParams{
    URL:                "https://github.com/org/repo",
    MountPath:          anthropic.String("/workspace/repo"),
    AuthorizationToken: "ghp_your_github_token",
}
```

So the MCP credential arrives through `VaultIDs`, and the repository's token arrives through `AuthorizationToken`.